**Why a Connection page change skips some Claude Desktop 3P users**

An edit on the **Connection** page of the Enterprise Admin Console can leave one group of Claude Desktop 3P users unaffected, unless the edit is to **Disabled models**. That happens when the group draws its connection and model settings solely from its permission policy. Such a connection starts as a duplicate of the organization-wide one with the request header values left out, which an administrator must type in. It is created inside the group's policy by clicking **Edit** beside **Inference provider**.